The engineers behind a tabletop campaign planner have one habit they apply everywhere: each vendor that stores data for them does so under a key made in the company's own cloud account. Now that Claude writes their quest outlines, they ask whether the same habit carries over.

Claude Platform supports it through CMEK, short for customer-managed encryption keys. The customer makes the key in its own AWS KMS, Google Cloud KMS, or Azure Key Vault, and control of it stays with the customer. Anthropic's part is to use that key to encrypt certain data at rest, which is narrower than all stored data. CMEK is optional, and an eligible organization gets it turned on through its Anthropic account team. Before attaching, the engineers should know that an attached key cannot be removed or replaced.